`claude-opus-4-20250514` is the model ID of Claude Opus 4, and `claude-sonnet-4-20250514` is the model ID of Claude Sonnet 4. Anthropic announced on April 14, 2026 that both models were deprecated, and it scheduled their retirement on the Claude API for June 15, 2026. Each model was given its own recommended successor: Claude Opus 4.8 for applications built on Claude Opus 4, and Claude Sonnet 4.6 for applications built on Claude Sonnet 4.